A marketing writer pastes an agent ID from a coworker into Claude Desktop and asks to start a conversation with it. The tool refuses, and he can't tell whether he copied the ID wrong.

The reply is "not available through this server", from the TypeScript MCP server for Claude Managed Agents in anthropics/claude-quickstarts (`managed-agents/mcp-server-typescript`). It means the agent is not in `ALLOWED_AGENT_IDS`, the allowlist of agents the server may reach. For tools that take a `session_id`, it means the session's agent is not on that list. The message is the same if the ID doesn't exist, so the refusal alone cannot tell him whether he mistyped. He can compare the ID with the output of `list_agents`, which, with the allowlist set, fetches exactly the allowed agents.